The cloud team at a board-game rules chatbot company takes requests once a week, so the developer wants a single ticket to cover all AWS work for storing Claude's safety data in the company's own account.

For customer-owned storage on Amazon S3, a feature of the Enterprise Frontier Safeguards beta that places a workspace's Sealed Safety Data in your bucket, the ticket needs three items, in this order:

1. Update the cloud organization's policies so that select external accounts are allowed access.
2. Create the bucket together with its encryption key.
3. Create the roles that give Anthropic access to the bucket.

All three happen in the company's own cloud account. Only after they exist does the work move to the Claude Console, where an Organization Admin connects the bucket and tests the setup.